A `foreach` loop over `resultsStream()` is the Claude API PHP SDK pattern for reading Message Batch results. Each pass yields an `$entry`. The loop tests `$entry->result->type` for `'succeeded'` and, when the test passes, reads the request's identifier from `$entry->customID` and the response from `$entry->result->message`.

```php
foreach ($client->messages->batches->resultsStream($batch->id) as $entry) {
    if ($entry->result->type === 'succeeded') {
        echo $entry->customID, ': ', $entry->result->message->stopReason, "\n";
    }
}
```

Entries whose type is `'errored'`, `'canceled'` or `'expired'` print nothing in this loop.